**Q: I was browsing the anthropics/claude-quickstarts repo and found a folder called `managed-agents/copilot-kit-ag-ui`. The name doesn't tell me much. What does it actually build?**

It builds a chat app in which a Claude Managed Agent acts as a personal finance assistant. Claude Managed Agents are agents that Anthropic runs for you, so in this quickstart Anthropic hosts both the agent loop and the container the agent works in. CopilotKit handles the user-facing side and renders the chat. Replies stream token by token, which means the text appears progressively while the agent writes it. The project's README is titled "Finance assistant: Claude Managed Agents × CopilotKit".